**Transcription, cleanup, captions and branding from Claude**

A recording might need a transcript, better audio, captions, or a company's brand styles, and it might be cluttered with retakes and filler words that should be removed. The Claude marketplace has a listing that claims each of these abilities for a single plugin. That plugin is Descript, a video and podcast editor that takes its direction from Claude.